**The `content` field of a Claude Messages API response (beta)**

`content` holds what the requested model generated in reply to `POST /v1/messages`. It is an array of content blocks, and each block's `type` determines its shape. A plain text reply looks like this:

```json
[{"type": "text", "text": "Hi, I'm Claude."}]
```

Text is one kind among several. The array can also contain thinking blocks (`BetaThinkingBlock`), redacted thinking blocks (`BetaRedactedThinkingBlock`), and blocks of type `tool_use`, `server_tool_use` and `web_search_tool_result`.